Temitope runs a two-person studio that builds websites for local bakeries and gyms. Lately the pages she gets from AI tools all look alike, and she wants something Anthropic itself maintains that addresses this sameness.

The Frontend Design plugin, named `frontend-design`, is aimed at that complaint. Its README says it "generates distinctive, production-grade frontend interfaces that avoid generic AI aesthetics." The plugin sits at `plugins/frontend-design` in Anthropic's `claude-plugins-official` GitHub repository, which is also the marketplace of that name for Claude Code. The location answers her question about who looks after it: `/plugins` is the folder for internal plugins that Anthropic develops and maintains, while `/external_plugins` holds earlier third-party submissions and Anthropic's channel plugins. The repository also tells users to make sure they trust a plugin before installing, updating or using it.